**Still animations in Claude Code under GNOME**

A Linux user whose GNOME desktop is set to reduce motion will find that most Claude Code animations don't move. Claude Code started following that GNOME setting on December 21, 2026, with version 2.1.354. Someone who prefers the animations can bring them back from inside Claude Code: open `/config` and switch off the option called "Reduce motion".